Trimming a Claude API transcript starts with picking the SDK namespace. Because the pruning feature, context editing, is in beta, requests use `client.beta.messages.*` and carry the beta `context-management-2025-06-27`. Next comes the choice of what to clear. Thinking blocks are handled by `clear_thinking_20251015`, while old tool results are handled by `clear_tool_uses_20250919`. The chosen type is placed under `context_management.edits`, shown here for thinking blocks:

```json
{
  "context_management": {
    "edits": [{"type": "clear_thinking_20251015"}]
  }
}
```